**What usually causes each part of a Claude Code request to change? I'm trying to predict cache misses.**

Claude Code builds a request in three layers, and each has its typical trigger:

| Layer | Typically changes |
| - | - |
| System prompt (core instructions, tool definitions) | When the set of loaded tool definitions changes |
| Project context (CLAUDE.md, auto memory, unscoped rules) | At session start, or following `/clear` or `/compact` |
| Conversation (messages, responses, tool results) | On every turn |

Treat these as the common cases rather than a complete list. Two settings outside the layers, the model and the effort level, also affect what the prompt cache keeps.